**"Dynamic workflows" sounds like a pipeline definition I author up front. Is that right?**

No, the author is the agent. In Claude Managed Agents, dynamic workflows are programs that an agent writes in order to run many agents in the background and combine their results. They belong to multiagent orchestration, the feature that lets a session's agent hand work to other agents. Suppose the task is to summarize a large pile of customer interviews. With a dynamic workflow, the agent writes a program that runs many agents on the job in the background and then merges what they return.